**I need something short for an executive and something thorough for myself. What kind of report does the research-agent demo's competitive analysis command ask for?**

It asks for a report that serves both readers, and adds a side-by-side comparison. The `/competitive-analysis` slash command, in the research-agent demo of Anthropic's anthropics/claude-agent-sdk-demos repository, tells the agent under "Output Format" to create a report suitable for three uses:

- An executive briefing, which is a 1-page summary
- A detailed analysis, which holds the full findings
- A comparison matrix, which sets the company or product against its competitors

The 1-page length applies to the executive briefing.